One function is left to write in a collector for an online chess school: given the saved state, where should the once-a-day catch-up on security sign-offs begin? The draft always returns "15 days ago," which mishandles both a fresh install and a long pause.

The daily re-read of Security posture activities from the Claude Platform Compliance API Activity Feed normally sets `created_at.gte` to 15 days before now, and the integration records the start time of each re-read that completes. Two cases change the value.

When no start time has been recorded, `created_at.gte` can go as far back as the team needs. The feed retains activities for 6 years.

When the latest recorded start is more than a day old, the next daily re-read sets `created_at.gte` to 15 days before that recorded start. After a five-day pause, for example, the window opens about 20 days before now.